**Role by Role: What Changes With Figma Make**

Figma Make is Figma's Claude-powered product for turning prompts or existing designs into interactive prototypes and apps. Anthropic's Figma case study says the product is blurring the boundaries between roles and changing how teams approach product development. The comparison below sets out what the case study says each role can now do, and who at Figma spoke about it.

**Product managers** can prototype. Figma product manager Alex Mullans described the people he had in mind: "Product managers who think in spreadsheets and data tables can now create visual prototypes to communicate their ideas."

**Engineers** can design. Mullans pointed to the time saved on CSS, the styling language for web pages: "Engineers can quickly mock up interfaces without spending time with CSS."

**Designers** can ship software. This is the case study's own statement, made alongside its claims about engineers and product managers.

In each case a role takes on work usually associated with another one. The product manager and the engineer move toward visual design, while the designer moves toward working software.

A separate statement addresses what a specific model produces inside the product. Loredana Crisan, Figma's Chief Design Officer, said: "Claude Opus 4.6 generates complex, interactive apps and prototypes in Figma Make with an impressive creative range." Her remark concerns Claude Opus 4.6 by name, whereas Mullans's remarks concern what product managers and engineers can do and name no model version.